**Q: When logging work in Canopy, what separates a story from a task or a bug?**

The Canopy build plan in Anthropic's archived `riv2025-long-horizon-coding-agent-demo` repository defines each one. A story is a user-facing feature or requirement, in the form "As a user, I want X so that Y", and it is estimated in story points. A task is a technical work item, such as development or infrastructure, estimated in story points or time. A bug is a defect or issue to fix, often urgent or high priority, and is shown in a red/terracotta color for visibility.

All three types can have sub-tasks, and each links to a parent epic, the larger body of work that spans multiple sprints.